Compared side by side, the Messages API and Claude Managed Agents (beta) divide the work of an agent loop differently.

- **Messages API:** direct access for prompting the model. You write the loop, which gives you fine-grained control.
- **Claude Managed Agents:** a pre-built, configurable agent harness that runs on managed infrastructure. The loop comes with it.

The deciding question is whether you want to build the loop or have it supplied.